`/design-sync` is a Claude Code command that pulls a design system (a brand's colors, typography and component patterns) into Claude Design, so everything built there starts from existing components.

```
/design-sync
```

One design system or several can be brought in, from a GitHub repo, design files, raw uploads or a local codebase. Claude then builds with the real components, checks its own output against the design system and makes corrections before the user sees them.